Can a hotel chain's experiments team share an agent server with the team whose agents change live room rates? The platform lead wants prototypes kept away from the rate-system tokens, and plans to name each team's secrets differently in one AWS Secrets Manager prefix.

Naming won't separate them. A self-hosted Claude Managed Agents server writes vault credential secrets under a prefix, the name prefix reserved for it in `secret_store`, and one identity reads that whole prefix. When two groups must not reach each other's credentials, each group needs its own deployment. Each deployment gets its own prefix or key vault and its own identity.

The rates deployment could use this block, and the experiments deployment a different `prefix`:

```yaml
secret_store:
  type: aws_secrets_manager
  region: us-east-1
  prefix: cma-server/prod/
```

On Azure Key Vault, a role covers a whole key vault, so each deployment needs a separate key vault.